**PHP dev here. The examples say `max_content_tokens`, but that doesn't look like what my SDK uses. What's the spelling?**

In the PHP SDK it is `maxContentTokens`. The web tool fields of Claude Managed Agents (beta header `managed-agents-2026-04-01`) change case by language: Java and PHP use camelCase, while C# and Go use PascalCase.

| Python | Java, PHP | C#, Go |
| --- | --- | --- |
| `allowed_domains` | `allowedDomains` | `AllowedDomains` |
| `blocked_domains` | `blockedDomains` | `BlockedDomains` |
| `allowed_hosts` | `allowedHosts` | `AllowedHosts` |
| `user_location` | `userLocation` | `UserLocation` |
| `max_content_tokens` | `maxContentTokens` | `MaxContentTokens` |

The toolset's `configs` array, which holds the `web_search` and `web_fetch` entries, is spelled `Configs` in C# and Go. `allowed_hosts` belongs to the environment, while the other four fields sit on tool entries.